**We already run one Claude Enterprise MCP tunnel stack through Argo CD. For a second install, can I point the existing Application at the new values?**

Don't do that if you want both to run. Reusing the Argo CD Application of a running tunnel stack replaces that stack, so the first deployment would be swapped out for the second.

Create a separate Application. Give it the install's name, which is the name you used when you stored that install's connect token, and set its destination to the Kubernetes namespace with that same name. For an install named `mcp-tunnel`, the Application is called `mcp-tunnel` and deploys to the `mcp-tunnel` namespace.